A support lead keeps hearing that one troubleshooting article gives the wrong steps, but he cannot remember where it lives. Before asking Claude for help, he wants to know which operations on pages and files it would actually have.

Promptless, a documentation plugin on the Claude marketplace, includes six tools whose names refer to documentation files and collections:

- `list_doc_collections`
- `list_documentation_files`
- `read_documentation_file`
- `search_documentation`
- `edit_documentation_file`
- `write_documentation_file`

Going by the names, two of them list, one searches, one reads, one edits and one writes. They line up with the listing's statement that Claude, once connected to Promptless, can search across every page and read and edit content directly. For his misplaced article, `search_documentation` is the name that matches finding it, and `edit_documentation_file` matches correcting it.